Turning on **Allow API keys to perform sensitive actions** in the Claude Console does not open every sensitive Admin API request to every kind of key. Setting a workspace's External Storage or human review, changing OpenTelemetry destinations or the workspaces they cover, and sending `data_controls` requests all remain closed to the key type that has no user or service account behind it: the Console Admin API key.